After a week of demos on a spare desktop, a team making a recipe-planning app has an agent that works well. Someone proposes to copy the same containers to a bigger server and point paying customers at it on launch day.

The team has been running self-hosted Claude Managed Agents with Docker Compose, which starts the server, its PostgreSQL database, and the session workers on one machine. That Compose stack is for development, not for production. It serves plain HTTP, and agent tools run in containers on the Docker host.

For production, Anthropic recommends deploying on Kubernetes with the two Helm charts that belong to the release. The team can keep Compose for local development and plan the launch around those two charts.